Leaving `Thinking` unset in the Anthropic Go SDK is not neutral across a model upgrade. The field on `MessageNewParams` controls Claude's internal reasoning. On Opus 4.7 and Opus 4.8, omitting it meant that no thinking took place. On Claude Opus 5 the same omission runs adaptive thinking, in which the model decides dynamically when and how much to reason, so identical Go code behaves differently once the Claude API request targets Claude Opus 5.